**Where am I supposed to put my key when trying out Claude Managed Agents locally in TypeScript? Pasting it into the file feels wrong.**

Your instinct is right: don't hardcode it. Construct the client with no arguments, which is the preferred form for local development:

```typescript
import Anthropic from "@anthropic-ai/sdk";

const client = new Anthropic();
```

The SDK resolves credentials from the environment by itself. It can use the `ANTHROPIC_API_KEY` variable, the `ANTHROPIC_AUTH_TOKEN` variable, or a profile created by `ant auth login`, so setting up one of these is enough.

A constructor option also exists, written `new Anthropic({ apiKey: "your-api-key" })`. Save it for the case where you must inject one specific key into the client.